# Code review: log notifications in an existing MCP server

The change under review touches a Model Context Protocol (MCP) server targeting protocol version `2026-07-28`. On every failed connection attempt it sends the message below on the client's `subscriptions/listen` stream, and it silently ignores log levels that it does not recognize.

```json
{
  "jsonrpc": "2.0",
  "method": "notifications/message",
  "params": {
    "level": "error",
    "logger": "database",
    "data": {
      "error": "Connection failed",
      "password": "example-password"
    }
  }
}
```

**Blocking: a secret in `data`.** Log messages MUST NOT contain credentials or secrets, personal identifying information, or internal system details that could aid attacks. Remove `password`. Implementations SHOULD also validate all data fields, control log access, and monitor for sensitive content.

**Blocking: wrong stream.** `notifications/message` belongs to a single request. It MUST NOT go out on `subscriptions/listen`, or on any stream other than the one carrying the response to the request that set the log level.

**Please fix: unknown levels.** When `io.modelcontextprotocol/logLevel` in a request's `_meta` holds an unrecognized value, the server SHOULD reject the request with JSON-RPC error `-32602` (Invalid params). Use `-32603` (Internal error) for internal errors.

**Please fix: volume and context.** Servers SHOULD rate limit log messages, and this code sends one per attempt with no limit. They SHOULD also put relevant context in `data`, keep logger names consistent, and remove sensitive information.

**Follow-up: migration.** Logging is deprecated as of `2026-07-28`. Existing implementations SHOULD move to `stderr` for stdio transports or to OpenTelemetry for structured observability, and new ones SHOULD NOT adopt the feature.